Moving a Claude Mythos 5.1 workload from Google Cloud to Microsoft Foundry requires no change to the model string, while moving it to Amazon does. Amazon Bedrock expects `anthropic.claude-mythos-5-1`, and Amazon Bedrock (bedrock-runtime) adds one more segment to give `global.anthropic.claude-mythos-5-1`. Foundry, both variants of Claude Models on Google Cloud (Google managed and Anthropic managed) and the Claude API all share the unprefixed form, `claude-mythos-5-1`. The model is restricted to organizations verified through Anthropic's verification programs.